**Code review: `ui.domain` for an MCP App in Claude**

*Change under review:* the author set `_meta.ui.domain`, the resource field that lets Claude conversations share one sandbox origin for an MCP App, and reports that Claude Desktop now shows an error where the app used to render. The connector is configured in Claude as `https://example.com/mcp`. The author generated the value with this command:

```shell
node -e 'const yourServerUrl = "https://example.com/mcp/"; console.log(require("crypto").createHash("sha256").update(yourServerUrl).digest("hex").slice(0,32) + ".claudemcpcontent.com")'
```

**Comment 1: the error is a validation failure.** Claude compares `ui.domain` with the connector URL. On the web and in Claude Desktop, a failed check produces an error instead of the rendered app.

**Comment 2: the input has an extra slash.** The hashing logic is correct, but `yourServerUrl` ends in `/mcp/` while the configured connector ends in `/mcp`. The digest covers the whole URL string, including scheme, path, and trailing slash, so these two inputs give different values. Please regenerate from the exact URL configured in Claude:

```shell
node -e 'const yourServerUrl = "https://example.com/mcp"; console.log(require("crypto").createHash("sha256").update(yourServerUrl).digest("hex").slice(0,32) + ".claudemcpcontent.com")'
```

**Comment 3: the local build also sets the field.** When this server runs as a local stdio connector, validation fails whichever string was hashed. Local connectors have no URL, which makes `ui.domain` unavailable to them. Either drop the field from that build, or deploy the server as a remote connector if it needs `ui.domain`.